**Less input always means a lower Claude API bill, so hiding everything behind tools and deferred loading must be a no-brainer. Right?**

Not quite. Progressive disclosure, meaning sending what the task needs and letting the model fetch the rest, is applied case by case, and every technique has a skip-when condition. Leave a reference document in the prompt when most calls consult most of it, since a document in the cached prefix is cheap, or when your eval shows misses on rules the model must now look up. Tool search with `defer_loading` pays once schemas pass roughly 10K tokens; below that, the search step is overhead. Files API plus code execution only adds tokens when there is nothing to extract or compute.